Claude Design chooses components more reliably when the prompt names them. Phrases like "use the ProductCard component" or "follow the same layout as the settings page" tell Claude which ones to use. In a large repository it also helps to point Claude at the interface code by saying which package or folder holds the components. Both habits help whether the prototype draws on a design system or on a Claude Code session in the repository.